Deciding whether an incoming Zoom webhook passes verification takes a single equality test. The server computes `v0=<hex digest>` from the webhook secret and a message containing the request's timestamp and body, then compares it with the signature on the request; any difference means failure. That signature is read from the `x-zm-signature` header, while the timestamp in the message is taken from `x-zm-request-timestamp`. In the authentication guide of the Zoom plugin, a partner-built plugin in Anthropic's knowledge-work-plugins repository, the test is written like this, with `signature` holding the hex digest:

```javascript
const expected = `v0=${signature}`;
return req.headers['x-zm-signature'] === expected;
```